**What exactly is Claude Managed Agents? I keep seeing the name.**

Claude Managed Agents is a prebuilt agent harness, the scaffolding that drives a model through a task, running on managed infrastructure. On Claude Platform it is the option to choose over the Messages API when your agent is complex and long-running. Anthropic operates the tool loop and handles multiagent orchestration, so you do not write that loop yourself. State lives in sessions, which keep both history and files for you. For the sandbox you have two choices: a Linux container hosted by Anthropic, or a self-hosted sandbox. The Messages API, by contrast, leaves the loop, the history and the sandbox to you.